**Q: Where do users type their proxy username and password in Claude Desktop on 3P? I keep waiting for a prompt.**

No prompt will appear. The app, the agent (its Claude Code engine) and the built-in GitHub connector's server all lack interactive proxy sign-in, so requests through a proxy that requires a username and password fail.

Run a local forwarding proxy on the device, for example Cntlm or Px, that authenticates to your corporate proxy. Then point either the OS proxy settings or the `egressProxyUrl` managed configuration key at that local proxy. The key takes an `http://` or `https://` proxy URL and requires Claude Desktop 1.44121.1 or later. Claude Desktop reads it once at launch, so quit and reopen the app after setting it.